Amara, a researcher labeling survey answers with Claude, submitted a large job last week and lost the note where she saved its identifier. She wants to find it again, see whether it is still running, and learn where its output lives.

Calling the Claude API's List Message Batches endpoint (`GET /v1/messages/batches`) gives her those details. In the example response, each batch in `data` includes these fields:

```json
{
  "id": "msgbatch_013Zva2CMHLNnXjNJJKqJ2EF",
  "type": "message_batch",
  "processing_status": "in_progress",
  "results_url": "https://api.anthropic.com/v1/messages/batches/msgbatch_013Zva2CMHLNnXjNJJKqJ2EF/results"
}
```

The `id` there starts with `msgbatch_`. The example batch also carries five timestamps: `created_at`, `expires_at`, `ended_at`, `cancel_initiated_at` and `archived_at`. Amara matches `created_at` to the day she submitted the job, checks `processing_status`, and takes the address from `results_url`.